**Trade-offs of Claude Managed Agents**

Claude Managed Agents comes with two notable trade-offs when weighed against building a large job on the Messages API. The first concerns files: they must be uploaded, or a GitHub repository must be mounted. The second concerns release status, since Managed Agents is in beta. Which of the two matters more depends on the job, and a developer comparing the options should weigh them against what Managed Agents would add for that particular work.